**Error messages of the sample `calculator` tool**

The error messages returned by the `calculator` tool were one subject of agent feedback in the Claude Cookbook "Tool evaluation" sample report (Python notebook, September 10, 2025, model set to `claude-sonnet-4-6`). On the pH task, the agent noted that the messages indicated a function was missing but provided no alternatives and no guidance on supported syntax. Its recommendation was to return more helpful errors that suggest the correct syntax.